`inference.gateway.streaming`, set to `false` and then applied, ends streaming on a self-hosted Claude Managed Agents server. Two things come before it. The read timeouts of the model gateway and its proxies should already match `limits.model_call_timeout` (20 minutes by default). The server should also already use the `gateway` provider, and a server coming from another provider must first drop settings that `gateway` doesn't accept, such as `inference.model_fallback`, or it won't start.